**How cost rows are ranked by default, and how to change it**

With no sorting parameters, the Claude API's Get Cost By Dimension report lists the highest post-discount spend first. That comes from two defaults, `order_by=amount` and `order=desc`. Lowest spend first needs `order=asc`. Ranking by pre-discount list price needs `order_by=list_amount`, and the third choice, `order_by=time`, sorts by time bucket only when `time_bucket_width` is set. The endpoint is a beta feature that organizations with HIPAA readiness enabled cannot use.

```http
GET /v1/organizations/analytics/cost?starting_at=2026-09-01T00:00:00Z&group_by[]=workspace_id&order=asc
anthropic-beta: analytics-usage-cost-2026-08-24
```